The speed-to-lead skill in Anthropic's Small Business plugin answers an Out-of-scope lead honestly, stating that the business doesn't do the requested work and referring the prospect to someone who does. The skill reasons that in a small market the referral comes back, while the alternative is a review complaining nobody answered. When no referral is available, it still calls for a short decline such as "Not something we do, sorry — didn't want to leave you hanging," which it says beats silence.